**Confirming that the right key was retired**

Noor manages tooling for a radio newsroom where several Claude API keys have similar names. After permanently disabling one, she wants her confirmation message to show something a colleague can recognize at a glance.

She used Revoke API Key, the Claude API's beta organization endpoint `POST /v1/organizations/api_keys/{api_key_id}/revoke`. Its example response includes a `partial_key_hint`, a shortened form of the key, along with the key's type:

```json
{
  "key_type": "user",
  "partial_key_hint": "sk-ant-api03-R2D...igAA"
}
```

The hint keeps characters from the start and end, with the middle replaced by `...`. In that example `key_type` is `"user"`. Noor prints both values in her confirmation, so the colleague can compare the hint with the key they remember. The check only confirms what happened, since revocation can't be reversed.